# Decision guide: which container holds a raw JSON schema in your Claude SDK

Structured outputs on the Claude API makes Claude's response follow a JSON schema. When that schema comes from a file, an OpenAPI spec or runtime code rather than from a type in your language, send it raw, as plain JSON data in `output_config.format`. The language decides the container.

**If you write TypeScript,** wrap the schema object in `jsonSchemaOutputFormat()` from `@anthropic-ai/sdk/helpers/json-schema` and call `client.messages.parse()`. Zod is not required, and the API's response conforms to the schema.

```typescript
output_config: { format: jsonSchemaOutputFormat(schema) }
```

**If you write C#,** fill a `Dictionary<string, JsonElement>`, converting the values of `type`, `properties`, `required` and `additionalProperties` with `JsonSerializer.SerializeToElement(...)`. Set the following on `MessageCreateParams`, and send it with `client.Messages.Create`.

```csharp
OutputConfig = new OutputConfig
{
    Format = new JsonOutputFormat { Schema = schema },
},
```

**If you write Go,** a `map[string]any` with those same four keys is the schema. It goes into `anthropic.MessageNewParams` for `client.Messages.New`.

```go
OutputConfig: anthropic.OutputConfigParam{
	Format: anthropic.JSONOutputFormatParam{Schema: schema},
},
```

**If you write Java,** use builders. `JsonOutputFormat.Schema.builder()` takes one `.putAdditionalProperty(key, JsonValue.from(value))` call per key, such as `.putAdditionalProperty("type", JsonValue.from("object"))` or `.putAdditionalProperty("additionalProperties", JsonValue.from(false))`. Wrap the built schema as shown, give the result to `MessageCreateParams.builder().outputConfig(outputConfig)`, and send with `client.messages().create(createParams)`.

```java
OutputConfig outputConfig = OutputConfig.builder()
    .format(JsonOutputFormat.builder().schema(schema).build())
    .build();
```

In each snippet, `schema` is the language's container described just above it. Whatever the language, set `additionalProperties` to `false` on every object, remove unsupported features (they return a 400 error), and drop keywords that are not JSON Schema, such as OpenAPI's `nullable`.